Legal Data Hunter, Midpage and Trellis are Claude's MCP connectors for legal research and case law. Legal Data Hunter offers 31M+ documents from 160+ jurisdictions, including EU consolidated law, case law from supreme and constitutional courts, and official doctrine. Midpage is a case law database with everything hyperlinked to real sources for verification. Trellis, which Anthropic's article "Claude for the legal industry" describes as the largest state trial-court dataset in the US, includes dockets, rulings, verdicts and filings for judge and opposing-counsel analytics and motion drafting.